**Precedence among RBAC Groups with Claude Code managed settings**

Precedence among the RBAC Groups that have Claude Code managed settings is expressed as a ranked list of group IDs, strings such as `rbac_group_012rppKaSVsmTo6NqRDXQXNF`, starting with the group that ranks highest. An ID in the list may belong to a group that has been deleted, since deleted groups with settings stay in it. The beta Claude Code Managed Settings API, open to Claude Enterprise organizations only, returns this list in the configuration object's `rbac_group_order` field.